# Image paste not working in Claude Code on macOS

A Mac user copies a screenshot, presses the usual paste shortcut in Claude Code's terminal prompt, and the image doesn't arrive. The reason is that Claude Code has separate shortcuts for the two kinds of clipboard content. Text goes in with Cmd+V, the key combination that was just pressed. Getting an image from the clipboard takes the Control key instead of Command, so the shortcut to use is Ctrl+V.